**Ads by Markifact: verified? Which categories?**

The Ads by Markifact plugin carries the Verified developer tier in the Claude marketplace. A Verified plugin is one that comes from a developer whose identity Anthropic has verified, and in this case the developer is Markifact. As the marketplace defines it, the label is a statement about who made the plugin: Anthropic has confirmed the developer's identity. For categories, the marketplace files Ads by Markifact under two, Marketing and APIs.